`BetaManagedAgentsTextBlockType`, with its constant `BetaManagedAgentsTextBlockTypeText`, is one of the enum types dropped in v2 of the Claude API Go SDK (API version `2026-10-21`). Required fields with a single possible value now use a type from the `shared/constant` package, as `TextBlockParam.Type` already did. Nearly all are the `Type` field of a struct under `client.Beta`: Agents, Deployments, Deployment Runs, Dreams, Environments, Memory Stores, Sessions, User Profiles, and Vaults. Optional fields are exempt, so `BetaManagedAgentsBashToolConfigParams.Type` keeps its enum.